Hannah runs engineering at a small publishing startup. She wants AI help with her team's coding, and she must also design a system that processes manuscripts in several steps. She is unsure whether to fix those steps in advance or build something more open-ended.

The last two teaching modules of the Claude Academy course "Building with the Claude API" cover both questions. "Anthropic apps - Claude Code and computer use" includes Claude Code setup, Claude Code in action, and enhancements with MCP (Model Context Protocol) servers. "Agents and workflows" has lessons on three workflow types: parallelization, chaining and routing. It continues with agents and tools, environment inspection, and "Workflows vs agents", the lesson that compares the two approaches Hannah is weighing. "Quiz on Agents and Workflows" closes that module, and the course's Final Assessment comes next.